A shell command that downloads a font package succeeds in one environment of a wedding-invitation design agent and fails in another, although both use identically configured servers. The developer compares server settings and finds no difference.

In self-hosted Claude Managed Agents, the command doesn't run on the server. Programs called workers take work from the server and run the agent's shell and file tools in sandboxes. The server's fixed list of destinations says nothing about them. A worker has whatever network access you allow the container, VM, or other sandbox that it runs in, and each command that an agent runs through the worker gets that same access.

The comparison to make is between the two sandboxes' network rules. Those rules deserve care in the other direction too: a sandbox with open network access gives it to every agent command.